**Checking the Redis session adapter against a real server**

Verifying the Claude Agent SDK's TypeScript reference Redis session store against an actual backend requires a running Redis, which `docker run -d -p 6379:6379 redis:7-alpine` provides. Next comes `npm install` inside `examples/session-stores/redis`. The server's address, here `redis://localhost:6379/0`, is supplied through the environment variable `SESSION_STORE_REDIS_URL` when launching the live tests:

```bash
SESSION_STORE_REDIS_URL=redis://localhost:6379/0 npm run test:live
```

By contrast, plain `npm test` in that directory runs mock-backed unit tests and needs no Redis.